# The `Me` Object in Common Room

Common Room has an object called `Me` that stands for the user who is currently authenticated. The partner-built Common Room plugin, kept in Anthropic's knowledge-work-plugins repository on GitHub, connects Claude to Common Room's MCP server and includes a reference guide on this object at `partner-built/common-room/references/me-context.md`. According to that guide, retrieving `Me` when a session begins supplies the LLM with the context it needs to personalize what it produces and to scope its queries correctly.

## Contents of the object

`Me` returns two kinds of information. The first is the user profile, which holds five groups of data:

- the login identifier, which is an email or a username
- the full name and display name
- the job title and role
- the Persona in Common Room, such as AE, SDR, CSM or Manager
- all linked profiles, such as a Salesforce user ID or a LinkedIn handle

The second is the set of user segments. This is a list of every segment that belongs to the user, and each entry carries the segment's name and its segment ID. The list matches what the user sees in the "My Segments" tab of the Common Room product.

## Purposes of the data

The guide names three uses for this context. Claude is to scope queries so that territory boundaries are respected, to personalize outreach and briefings, and to infer context for its reasoning from the user's Persona. Each use draws on a different part of the object: scoping relies on the segment list, personalization relies on the name, title and role, and the framing of outputs relies on the Persona.